**Q: How do I send a message to a Claude Managed Agents session and read replies live from one shell script? What do I need installed?**

You need the Anthropic CLI, `ant` 2.14.1 or later, plus `jq`. Hold the event stream on a file descriptor with process substitution, pause briefly, send, read line by line, then close the descriptor. `$SID` holds the session ID, and the commands are in the CLI's beta namespace.

```sh
exec {stream}< <(ant beta:sessions:events stream --session-id "$SID" \
  --transform '{type,text:content.#(type=="text").text,err:error.message}' --format jsonl)
sleep 1

ant beta:sessions:events send --session-id "$SID" \
  --event '{type: user.message, content: [{type: text, text: "Summarize X"}]}' > /dev/null

while IFS= read -r -u "$stream" event; do
  case $(jq -r .type <<<"$event") in
    session.status_idle|session.status_terminated) break ;;
    agent.message) jq -r '.text // empty' <<<"$event" ;;
  esac
done
exec {stream}<&-
```

Here `read -u "$stream"` reads from the held descriptor, and `exec {stream}<&-` closes it.